**Our team builds a SuiteApp. Is the NetSuite SuiteCloud plugin for Claude aimed at people like us?**

It is. The NetSuite SuiteCloud plugin on the Claude marketplace names two audiences: SuiteCloud developers and SuiteApp teams. A team building a SuiteApp belongs to the second group. According to the plugin's marketplace listing, it helps these users "create accurate, secure, and maintainable code and project artifacts." That wording covers project artifacts as well as code, and the three qualities are the listing's own claim about what the plugin helps with. Its skills, which span areas such as SuiteScript, SDF, security, permissions and documentation, are what the plugin provides toward that aim.